`type: "file"` resources, the uploads attached to a Claude Managed Agents (beta) session through its `resources` list, are mounted read-only. The agent can read such a file but does not edit it in place, so a modified version gets written to a new path. The mounted files live under `/mnt/session/uploads/`, which is separate from the agent's working directory. That working directory defaults to `/workspace`.